**A typical CLAUDE.md file**

CLAUDE.md, the project memory file that Claude Code reads at the start of each session, typically has Markdown sections that describe the project, list its commands and set its code style. Here is an example for a Next.js app:

```markdown
# Project

This is a Next.js 15 app using the App Router, Tailwind, and Drizzle ORM.

# Commands
- Dev server: `pnpm dev`
- Run tests: `pnpm test`
- Lint: `pnpm lint`

# Code Style
- Use 2-space indentation
- Prefer named exports
- All API routes go in app/api/
- Use server actions instead of API routes where possible
```

The format is plain headings, a sentence and short lists.